Hannah leads developer tooling at a game studio. While vetting the company proxy for the desktop app, she plans to skip anything to do with automatic approval checks, since she expects her programmers to approve each step by hand.

That check still belongs on her list. In Claude Desktop on 3P (third-party), sessions in the Claude and Code tabs run on Claude Code and send their requests to the organization's LLM gateway, which is Hannah's proxy. The gateway must pass the Auto mode review through. This requirement affects Auto mode, and it also affects the review of shell commands in **Manual** mode, so a team that stays in Manual mode depends on it too. Hannah confirms before rollout that the gateway lets the review through. She also verifies that it streams responses without buffering, because buffering affects Auto mode verdicts.